**How the message was sent can block reading it later**

On Claude Models on Google Cloud (Anthropic managed) and Claude Platform on AWS, a Safety Cases API read of a flagged message may keep returning 404 simply because you sent that message with a user profile. Claude Platform attaches conditions instead. There, check whether your credential is able to read messages sent with a user profile, and check for a mismatch between the message and the `anthropic-user-profile-id` header.